**Q: The Gong plugin for Claude only has tools for asking questions, right? Nothing for producing a brief?**

That's not quite right. The Gong plugin in the Claude marketplace provides three tools, and one of them is named `generate_brief`. The complete list is:

- `ask_account`
- `ask_deal`
- `generate_brief`

Two of the three names, `ask_account` and `ask_deal`, start with "ask", which may be where the impression came from. The plugin's listing names both activities: it says the plugin helps teams ask questions and generate briefs from Gong AI OS data, as well as surface risks, objections, next steps and stakeholder context.